Buffer is a social media tool for planning, scheduling and analyzing posts. It has a listing in the Claude Marketplace at claude.com/marketplace/plugins/buffer, where its tagline reads "Plan, schedule and analyze your social media posts." A user connects Buffer to Claude one time. From then on, Claude can work across every channel in that user's Buffer account, so a single connection covers all of them.